**An existing customer is already logged in to our product and connects our connector from Claude with `idp_hint=claude`. Which wins, their session or the hint?**

The session comes first by default. After saving Claude's authorization request, your server takes the first case that fits:

1. A logged-in person skips ahead to your permission screen. You can choose to treat them as logged out instead.
2. With `idp_hint=claude` present, send your sign-in request to `auth.claude.com` immediately, or show your optional Continue with Claude page first. Act on the hint only once per saved request.
3. Otherwise, show your login page. Its Claude button leads to the sign-in request, and any other login method goes to the permission screen.

Signing in with Claude is a Beta Service, and this behavior can change.